**Building a chat UI on the Claude Messages API. In what order do the blocks show up when thinking is on, and how many thinking blocks should I plan for?**

Plan for any number. A response can contain zero thinking blocks, a single one, or several back to back. Whenever Claude does think, those blocks lead the `content` array, before any `text` or `tool_use` block. Server tools add one exception: additional thinking blocks can appear after a tool result inside the same response, so thinking isn't confined to the top of the array. Each thinking block carries one of two things, either reasoning or a single progress update. Have your renderer walk through `content` and branch on each block's type.